**Archiving a workspace before deleting its user profile**

Archiving a Claude Platform workspace is permanent: it can't be undone. It is also the required first step for deleting a user profile that is attached to that workspace. A user profile is the per-end-customer record with a `uprof_` ID, and it becomes attached when `user_profile_id` is set in Create Workspace or Update Workspace. The order is fixed: archive the workspace first, and delete the user profile afterward.